*Odd one: Claude Sonnet 5 clearly digs through my whole pull request, yet the review it posts has just two comments. My prompt says "only report high-severity issues," which my previous model treated loosely. What changed?*

Most likely the instruction is now being taken at its word. Claude Sonnet 5 might follow phrases such as "only report high-severity issues," "be conservative," or "don't nitpick" more faithfully than earlier models did. It might investigate the code just as thoroughly and identify the bugs, then withhold any finding it judges to fall under the bar you stated. The visible symptom is what you describe: equal depth of investigation, with fewer investigations turning into reported findings. Lower-severity bugs are especially affected, so reconsider that line if you want them reported.